**`completed_at` and `badge_issued_at` are ten seconds apart in my Claude Academy record. Can I drop one?**

*They look like the same event logged twice, and I'd rather store a single column.*

Keep both, because they answer different questions. In an enrollment from the Admin API (one member's record in one course, for Claude Enterprise organizations), completion is shown by `status.type` being `completed`. The `badge_issued_at` field tells you whether and when the member got the course's badge.

If you kept only the badge date and inferred completion from it, you'd get wrong answers: some Claude Academy courses have no badge, and a badge can be deleted or revoked. Base completion reports on `status.type`, and base badge recognition on `badge_issued_at`.